Dana counts how many engineers have opted in to letting Claude look after their pull requests. Her report treats a blank "before" value as off, so it claims several people newly switched on something they may already have had.

The data comes from the Compliance API feed, `GET /v1/compliance/activities`. In a `claude_user_settings_updated` activity, a `claude_code_pr_steward_enabled` entry in `updates` records a change to the user's own PR Steward setting. Its `current_value` and `previous_value` are optional booleans or null.

```json
{
  "type": "claude_code_pr_steward_enabled",
  "previous_value": null,
  "current_value": true
}
```

A missing or null `previous_value` means the user had saved no setting, so the organization's setting applied until this change. Dana should report these rows as "followed the organization's setting, then saved their own", and count an off-to-on switch only when `previous_value` is `false`.